**`anthropic-beta: managed-agents-2026-04-01` on vault requests**

The header `anthropic-beta: managed-agents-2026-04-01` is required on the vault and credential endpoints of Claude Managed Agents, the endpoints that handle Anthropic-managed secrets. It goes alongside `anthropic-version` and an API key, which is sent in `x-api-key` or as `Authorization: Bearer <key>`:

```
anthropic-version: 2026-10-21
x-api-key: <key>
anthropic-beta: managed-agents-2026-04-01
```

The version shown is an example value. For `client.beta.vaults.*` calls, the SDK adds the beta header automatically.